**I ran my setup script inside a Claude sandbox, and the call to create an external key failed with a 403 and `sandbox_egress_restricted`. I figured my request body was wrong, but it looks fine. What's going on?**

The cause is where the request came from. `POST /v1/organizations/external_keys` in the Claude API returns HTTP 403 with `error.details.error_code` set to `sandbox_egress_restricted` when the call originates in a Claude sandbox with restricted network access. Such a sandbox isn't allowed to make this request.

There are two ways around it: send the request from outside the sandbox, or send it from a sandbox that has unrestricted network access.